**I see `end_char_index: 50` in a Claude citation. Is character 50 part of the quote?**

It isn't, because the end index is exclusive. A citation of a plain text document in the Claude API has the type `char_location` and this shape:

```json
{
  "type": "char_location",
  "cited_text": "The exact text being cited",
  "document_index": 0,
  "document_title": "Document Title",
  "start_char_index": 0,
  "end_char_index": 50
}
```

`start_char_index` counts from 0, so a range of 0 to 50 covers characters 0 through 49. `document_index` identifies the document among all document blocks in the request, also counting from 0, and `document_title` names it. `cited_text` gives you the passage itself and doesn't count toward output tokens, so you can display the quote without recomputing it from the indices.